Search, Shopping and Performance Max campaigns on Google Ads can be handled by a plugin from the Claude marketplace that also supports search and shopping campaigns on Microsoft Advertising (Bing Ads). Performance Max is listed under Google Ads only, while search and shopping appear for both platforms. This coverage belongs to Adspirer Search Ads.